# Thinking of the answering model as stream state

A streaming client usually accumulates one thing: text. Server-side fallback, the beta Claude Platform feature (header `server-side-fallback-2026-07-01`) that retries a refused request on another model, adds a second piece of state, the current model. It has two update rules. `message_start` sets it from `message.model`, and each `fallback` content block overwrites it with `to.model`.

In the Python SDK, where `stream` is the result of a streaming `client.beta.messages.create(...)` call, the rules look like this:

```python
model = None
for event in stream:
    match event.type:
        case "message_start":
            model = event.message.model
        case "content_block_start":
            block = event.content_block
            if block.type == "fallback":
                model = block.to.model
```

Tracing the variable through the documented handover shows when it changes. Assume `message_start` named `claude-opus-5-5`, and let `FALLBACK_MODEL_ID` stand for the model that takes over.

| Event | Index | Block | `model` afterward |
|---|---|---|---|
| `content_block_stop` | 0 | the interrupted block | `claude-opus-5-5` |
| `content_block_start` | 1 | `fallback` | `FALLBACK_MODEL_ID` |
| `content_block_stop` | 1 | `fallback` | `FALLBACK_MODEL_ID` |
| `content_block_start` | 2 | `text`, empty | `FALLBACK_MODEL_ID` |

Two details of the trace explain the code. No delta appears between the start and stop at index 1, so a check placed under `content_block_delta` would never see the handover, and the test has to sit in the `content_block_start` case. The `fallback` block also consumes index 1 by itself, which pushes the continuing text to index 2. By the time that text begins, the variable already holds the new model.